`claims.oid`, set to an Azure managed identity's complete object ID, is an exact-value match and the core of a narrow `match` block in an Anthropic federation rule for the Claude API:

```json
{
  "match": {
    "audience": "<APP_ID>",
    "claims": {
      "oid": "9f8e7d6c-1a2b-3c4d-5e6f-...",
      "tid": "<TENANT_ID>"
    }
  }
}
```

The object ID is shortened here, and a real rule needs all of it. A `subject_prefix` holding that same full ID is equivalent, and the Claude Console wizard sets both. Never put a wildcard or partial GUID in `subject_prefix`, as it matches more identities than intended.